A contractor can work on a Claude-powered campsite booking assistant only two evenings a week. The client already has an eval that writes into its own `runs/` folder, and the contractor wonders whether to rebuild it before starting repeated improvement rounds.

The eval hill-climbing loop for Claude apps (`/claude-api hillclimb`) runs for many rounds, possibly over several sessions. It therefore keeps state on disk, which lets it survive interruption and leaves the history visible. That suits a stop-and-start schedule.

The existing folder stays as well. A results layout from an earlier eval is kept, provided each run produces four things per case: the full transcript, `model`, `usage` and the grade dict. All four must come from the same model call. The default layout under `.claude/hillclimb/<flow-name>/` is for starting fresh, when no prior results directory exists.